**My understanding is that the positions I give the commercial-legal plugin at setup are what later reviews compare contracts against. Have I got that right?**

You have. The playbook positions captured by the cold-start interview, the setup step of the commercial-legal plugin in Anthropic's claude-for-legal repository, feed two commands:

```
/review
/review-proposals
```

The review skills diff contracts against those positions. There is a second use as well: the plugin's playbook-monitor surfaces proposals when practice drifts from the stated position. The interview explains this link at the moment it asks whether you have an existing playbook, contract standards document or fallback positions memo to share.